# Practice questions: identity and access in Claude Managed Agents on Amazon Bedrock

These questions cover the beta of Claude Managed Agents on Amazon Bedrock.

**1. Which two fields does a developer set on a new agent?**
`model` takes the inference profile ID of a Claude model. `execution_identity` names an IAM role, and Amazon Bedrock requires it. C# and Go write them `Model` and `ExecutionIdentity`; Java and PHP write the second as `executionIdentity`.

**2. An agent names role A, and a session of that agent names no role. Which role does the session run as? What if the session names role B?**
Role A in the first case and role B in the second. The agent's `execution_identity` applies unless the session supplies another role.

**3. A coordinator's session runs as role B. It uses a subagent whose own agent names role C. Which role does the subagent run as?**
Role B. Within a coordinator's session, subagents take the session's role, and the role on their own agent isn't the one used.

**4. Can the permissions of the role that signs API requests simply be copied to the session's role?**
No. The two roles need different permissions. AWS's guide to Claude Managed Agents lists them for both, and the service has `bedrock:` IAM actions of its own.

**5. A session can't reach an MCP tool. Where should the developer look?**
In two places. Amazon Bedrock AgentCore Gateway supplies agents' MCP tools, AWS's Web Search Tool among them, and access depends on the session's IAM role and on the gateway's own authorization.